**Review thread: "New corpus prompt beats baseline, confidence intervals don't overlap"**

The change under review edits the prompt of a Claude-powered app that synthesizes a corpus. An eval then scores reads against that corpus. The author built the corpus once per prompt variant and ran many reps (repeated scoring runs) over each build.

**Comment 1: the intervals measure the wrong thing.** Corpus generation is stochastic, and every rep read the same build. Your confidence intervals describe only how much scoring a fixed corpus fluctuates. How much the corpus differs from one build to the next was sampled once per variant, no gate sees it, and it can be the larger term.

**Comment 2: please don't answer with more reps.** Extra reps over one build tighten the interval and still reveal nothing about build variance.

**Comment 3: the missing measurement.** Restore the original prompt, rebuild the baseline corpus two or three times without touching it, and score each build by the same procedure. The spread among those scores is the floor a single edit must clear. This belongs before round 1 of a hill-climb.

**Comment 4: this has happened before.** In one climb, rescoring moved the train mean by about ±1.4, while three builds of one unchanged prompt spanned ~7 points. Every edit had been compared with a single baseline build, and none could be told apart from the default.

**Comment 5: if the spread is larger than one edit could plausibly produce.** Choose one:

- Build each variant K times and compare means pooled across builds.
- Move the lever closer to the score.

**Status:** changes requested, pending the no-change rebuilds.